The unmanaged baseline in the Claude Cookbook context engineering notebook (March 20, 2026) shows that an agent's context never shrinks without context management. Over five turns it measured 1,058, 166,043, 168,242, 332,821 and 335,279 tokens, rising each time. The final context was also the peak, 335,279 tokens. The log counted zero context events, the notebook's term for a firing of tool-result clearing or compaction.